**Carrying a session to a new machine by hand**

Resuming a Claude Agent SDK conversation on a second host is possible by transporting a single file. Save it when the first run produces it, then place it within any directory under `~/.claude/projects/` on the second host ahead of the `resume` call. The file to save is `~/.claude/projects/<encoded-cwd>/<session-id>.jsonl`. Check the bundled CLI version: Claude Code looks for the ID outside the current project directory, but versions before v2.1.223 limited the search to that directory and its git worktrees, a limit that remains in SDK releases shipping an older CLI.